**My rule of thumb is 750k words per million tokens. Will a 700k-word archive fit in Claude Fable 5.1's 1M context window?**

Probably not, because that ratio describes models that came before Claude Opus 4.7. A tokenizer is what splits text into tokens, and Claude Opus 4.7 introduced the one currently in use. With it, 1M tokens holds roughly 555k words, or about 2.5M Unicode characters. Models before that change fit around 750k words into the same million tokens. At the current ratio, 700k words comes to well over the 1M tokens that Claude Fable 5.1 can take. All of these numbers are approximate, so use 555k words as a planning estimate and leave some margin.